**Q: I'm building a chart from Claude's usage analytics and set `order_by=time`, but the rows still look ranked by token count. What am I missing?**

You most likely left out `time_bucket_width`. On the Claude API's beta `GET /v1/organizations/analytics/usage` endpoint, `order_by=time` takes effect only when time buckets are requested. Without them, `time` behaves the same as `total_tokens`.

With buckets set, rows are ordered by time bucket in the `order` direction, newest first by default. Within one bucket they are ordered by `total_tokens`, highest first. For a chronological chart, add `order=asc`, and include `ending_at`, which bucketed requests require:

```
GET /v1/organizations/analytics/usage?starting_at=2026-03-01T00:00:00Z&ending_at=2026-03-08T00:00:00Z&time_bucket_width=1d&order_by=time&order=asc&group_by[]=model
```

The endpoint takes an Admin API key or a `read:analytics` key and rejects organizations with HIPAA readiness enabled.